`BedrockBackend`, imported from `com.anthropic.bedrock.backends`, is the Anthropic Java SDK class that points an `AnthropicOkHttpClient` at Claude on Amazon Bedrock. It accepts a bearer token in two ways. `BedrockBackend.fromEnv()` picks the token up from the `AWS_BEARER_TOKEN_BEDROCK` environment variable, while `BedrockBackend.builder()` takes it in code through `apiKey`, together with a region.

```java
// Option 1: AWS_BEARER_TOKEN_BEDROCK is set
AnthropicClient client = AnthropicOkHttpClient.builder()
    .backend(BedrockBackend.fromEnv())
    .build();

// Option 2: token in code
client = AnthropicOkHttpClient.builder()
    .backend(BedrockBackend.builder()
        .apiKey("your-bearer-token")
        .region(Region.US_WEST_2)
        .build())
    .build();
```